**A teammate told me workload identity in the Anthropic Rust SDK won't activate unless I also export a service account ID and a workspace ID. Is that right?**

Your teammate is mistaken. `ANTHROPIC_SERVICE_ACCOUNT_ID` and `ANTHROPIC_WORKSPACE_ID` are optional: the Anthropic Rust SDK sends them if they are set, and it does not need them in order to select a workload identity from the environment.

The required variables are `ANTHROPIC_FEDERATION_RULE_ID`, `ANTHROPIC_ORGANIZATION_ID` and one of `ANTHROPIC_IDENTITY_TOKEN_FILE` or `ANTHROPIC_IDENTITY_TOKEN`. If the workload identity isn't chosen, check those first. Then make sure that `ANTHROPIC_API_KEY` and `ANTHROPIC_AUTH_TOKEN` are unset, since `build` searches for other credentials only in that case, and that `ANTHROPIC_PROFILE` isn't naming a profile, which comes earlier in the search.